# Questions from terminal users who move to the Claude Desktop Code tab

**I pressed Shift+Tab and my permission mode didn't change. Is something broken?**
No. In Claude Code's terminal interactive mode Shift+Tab cycles permission modes, but the Code tab in Claude Desktop doesn't use it that way. Open the permission mode menu with Cmd+Shift+M on macOS (Ctrl+Shift+M on Windows and Linux), then press a digit from 1 to 9 to select an entry.

**Are there similar keys for the model and effort?**
Yes. On a Mac, Cmd+Shift+I opens the model menu and Cmd+Shift+E opens the effort menu. The number keys pick items in those menus too.

**What does Tab do?**
When the prompt box is empty, Tab accepts the suggested prompt. The Right arrow key does the same.

**How do I interrupt Claude, or see more of what it is doing?**
Esc stops Claude's response. Ctrl+O cycles through the view modes, which control how much detail the chat transcript shows.

**Where can I see every shortcut?**
Cmd+/ on macOS or Ctrl+/ on Windows displays all shortcuts available in the Code tab.

**Does Desktop have a separate usage allowance from my terminal work?**
It doesn't. Plan usage is shared across all your Claude Code surfaces. To view it, click the usage ring, which sits either under the prompt box or beside your name at the bottom of the sidebar.